**Q: My hook matches on `TodoWrite`, which I thought Claude Code always used for its checklist, yet it never fires. What's going on?**

`TodoWrite`, the tool that manages the session task checklist, is disabled by default in Claude Code. The tools used in its place are `TaskCreate`, `TaskGet`, `TaskList`, and `TaskUpdate`. Hook matchers use exact tool names, so a matcher on a disabled tool has nothing to match. To turn `TodoWrite` back on, set:

```
CLAUDE_CODE_ENABLE_TASKS=0
```

This setting re-enables `TodoWrite` in sessions that have the task-tracking tools. Those tools are provided by default only on certain models, and on other models when you opt in. Alternatively, point your hook at the four `Task` tool names above.